**Q: Why am I getting -32021 back when my MCP client calls `tasks/get`?**

Code `-32021` is Missing Required Client Capability, and it points to a client that has not declared the tasks extension. SEP-2663, the MCP Tasks Extension proposal created 2026-04-27, says servers MUST return it when a non-declaring client issues `tasks/get`, `tasks/update` or `tasks/cancel`. They MUST also return it when such a client requests task notifications on `subscriptions/listen`.

A client signals support in its per-request capabilities, inside the request's `params`:

```json
"_meta": {
  "io.modelcontextprotocol/clientCapabilities": {
    "extensions": {
      "io.modelcontextprotocol/tasks": {}
    }
  }
}
```

SEP-2663 is a Final, historical record. The current MCP specification has the authoritative requirements.